**I'm building an alert on Claude Desktop policy check failures. What attributes do I get, and is there a "resolved" event to close the alert?**

A failed policy check sends `desktop_ssh_policy_check_failed` to the collector set in `otlpEndpoint`. Its `reason` is `rules` when Claude Code on the host lists none of the deny and ask rules sent with your policy as managed policy, or `claude_code` when Claude Code itself reports that it left your policy out. The `backend_kind` attribute is `ssh`, or `wsl` for a Code session in WSL. There's nothing to close the alert with automatically, since no event marks the recovery.